**A wrong `organization_id` isn't yours to correct**

Discovering that your first Terraform apply for Claude's customer-owned storage on Google Cloud (Enterprise Frontier Safeguards, beta) had an incorrect `organization_id` calls for no edits at all. Contact your Anthropic account team instead. When the original `organization_id` was right, supply the first apply's values again. This guidance covers two apply failures: "Instance cannot be destroyed." and "organization_id differs from the value that Terraform's state keeps".